# Briefing: fanning out the gap inventory in the Claude Code Migration Kit

The gap inventory in Anthropic's Claude Code Migration Kit is a flat table with one row per code site where the target language needs an explicit decision, such as nullability or ownership. Its prompt, `prompts/02-gap-inventory.md`, sets the following rules for spreading the work across parallel agents.

**Before fan-out.** Claude works the site list with complex cases first, backing each proposed answer with the call sites that show where a value is created, changes and escapes. It completes 20 rows, stops, and shows them to the human. Fan-out comes after that checkpoint.

**One file per writer.** Parallel agents never contend on a single file. Each classifier writes a shard of its own:

```
migration/inventory.<category>.tsv
```

**Merging.** The orchestrator combines the shards at the end. It deduplicates on the key (file, symbol, source_construct), which means a partial write costs nothing on retry, and it sorts the result deterministically.

**Reporting the total.** The orchestrator reports a mechanical receipt, namely the `wc -l` output of the merged file. A narrated total is not accepted. The prompt gives its reason: in Run 2 the narrated total didn't reconcile, so "the count is the audit."

**Detecting stalls.** While workers run, shard row counts must grow between polls. When a worker shows no growth for three minutes, it is treated as failed. Its rows are recovered from the journal or from disk, and the stall is reported. The prompt puts this duty on Claude in these words: "Stalls are yours to heal, not mine to notice."